Placing people by the groups they belong to becomes possible in Claude for Government after the identity provider has pushed one or more groups over its SCIM connection, the same connection that creates accounts automatically. From that point a tenant administrator can open the **Identity and access** page and add the rules that use group membership to place people, which are called provisioning rules.